**We evaluated Claude Haiku 3.5 the week it came out and ruled it out for screenshot analysis. Did we misconfigure something back then?**

Configuration could not have fixed it at that point. Claude Haiku 3.5 became available on the Claude API on November 4, 2024, and that release was a text-only model, so screenshots and other images were outside what it handled at launch.

Your conclusion did go stale a few months later. On February 24, 2025, Anthropic added vision support to Claude Haiku 3.5, enabling the model to analyze images. An evaluation run between those two dates was testing the model without vision, and it says nothing about how Claude Haiku 3.5 did with images afterward.